Family-tree searches on a genealogy site involve many archive lookups. The developer wrote `break` under the error branch of the event loop, and now one reported problem leaves the app deaf to the rest of the search.

With async tools in Claude Managed Agents (a session created with `async_tools={"type": "enabled"}`), the agent writes scripts that call its tools, and Anthropic's servers run those scripts. Scripts can stay open after a `session.error` event, so the event isn't a reason to leave the loop. The Python client reports the message and goes on reading:

```python
if event.type == "session.error":
    print(f"Session error: {event.error.message}")
```

The loop ends on other events: a `session.status_idle` whose `stop_reason.type` isn't `requires_action`, or `session.status_terminated`. Until one of those arrives, the genealogy app keeps answering tool calls as their events show up.